**Playground access without keys, logs, or billing**

Suppose a teammate needs to work in the Claude Console playground but has no reason to see the organization's API keys, usage logs, or billing details. The Console role that matches this need is called User. It hides those three things from the holder, and apart from the playground, the one other permission it includes is viewing MCP tunnels.